A recipe-import service uses Claude in a tool loop to read web pages. A small share of imports take far longer than the rest, and one engineer proposes adding a timeout while another proposes capping the steps.

Neither choice can be settled yet. On the Claude API, the slowest tasks (p99) are bounded with limits, retries and hedges, and the right one depends on why those tasks are slow. The cause has to be found first.

The team should pull the slowest recorded imports and look at where their time went. If loops keep going without finishing, a limit on calls matches. If replies run long, a limit on tokens matches. If a single call stalls, a count shown to the model will not hold, so an externally enforced stop such as a task timeout is needed.